Automated test crawls are the way one Claude Code scraping plugin validates what it has produced, according to its marketplace listing. Before that check, a typed extraction schema (the definition of the fields to collect) is built through an interactive approval loop, and page objects and navigation spiders are generated. These steps belong to the Zyte Web Data plugin, which counts them as part of the full scraping lifecycle that it handles.